**What programmatic tool calling does for a Claude agent**

*A teammate told me to look at "programmatic tool calling" because our agent calls the same tools over and over. What is it, and when does it help?*

With programmatic tool calling, Claude writes code that calls your agent's tools, and only the final result of that code reaches Claude. The individual tool results are handled by the code, so Claude doesn't read them. It suits agents that call tools many times when a simple rule could decide which results are worth keeping, such as "keep the 3 services that fail most." It is a weaker fit if Claude has to read each result before deciding on its next step.